**Which addresses can the MCP tunnel proxy connect to?**

*One of my MCP servers isn't on a private address. Can I add it to an allowlist and also switch off the IP check, just to be safe?*

Choose one of the two, because the settings are mutually exclusive. In the proxy for MCP tunnels on Claude Platform (research preview), `upstream.allowed_ips` names the destinations that the proxy is permitted to reach. Entries are IPv4 CIDR ranges or single addresses. Left unset, the list defaults to the RFC1918 private ranges, which don't cover a server on a public address.

The alternative, `upstream.disable_ip_validation`, is `false` by default. Enabling it removes upstream IP validation altogether. To reach a known server while keeping validation, list its address or range in `upstream.allowed_ips` and leave the disable flag alone.